Claude Sonnet 5.5 and Claude Haiku 5.5 each ran at their own default effort in Anthropic's internal defect-search benchmark on Claude Managed Agents, and those defaults differ. For Claude Sonnet 5.5 the level was `high`; for Claude Haiku 5.5 it was `medium`. This applied when each model worked alone and when it served as a subagent. Thinking was left at the Claude Managed Agents platform default, which has it turned on and lets the model choose when to think.